`message.stop_details` is the field to read when a Claude API reply is refused, which the Rust SDK (the `anthropic` crate, in beta) signals with `message.stop_reason` equal to `Some(StopReason::Refusal)`. A different stop reason, `Some(StopReason::MaxTokens)`, means the reply was cut off, and the response to that case is a larger `max_tokens` on the request.

```rust
use anthropic::types::messages::StopReason;

if let Some(StopReason::Refusal) = message.stop_reason {
    eprintln!("Refused: {:?}", message.stop_details);
}
```